**Claude Code and the Agent SDK: dynamically generated actions**

Claude Code and the Agent SDK can execute code, access files, and interact with external services on a user's behalf. Traditional software follows predetermined code paths, but these tools generate their actions dynamically from context and goals. That flexibility makes them useful, and it also means that the content they process can influence their behavior. Files, webpages, and user input all count as such content. This kind of influence is sometimes called prompt injection.